Finding which Claude surface each user's tokens came from takes `group_by[]=product`; without it the surface is never filled in. Expect labels such as `chat`, `cowork`, `chat_cowork_unified`, `claude_code`, `office_agent`, `claude_in_chrome`, `claude_design`, `claude_meetings` and `science`. Claude Tag, the Slack product, appears with a hyphen as `claude-tag`, and work Claude Security runs for the organization is `cc_security_autopatch`. Usage that cannot be tied to a known surface may be null, and some unattributed usage is labeled "other". These labels fill the `product` field of the legacy `GET /v1/organizations/analytics/user_usage_report` endpoint, available on Claude Enterprise with a `read:analytics` key.